Once a quarter, a used-boat marketplace compares 350 listings against manufacturer spec sheets. Its lead agent hands listings to helper copies a group at a time, waits, then sends the next group.

That pause comes from the roster, the list of agents a Claude Managed Agents (beta) coordinator delegates to: a session holds 25 child threads at once, so larger jobs go in batches. Dynamic workflows suit this kind of work, such as reviewing hundreds of documents, cross-checking many sources or repeating one step across many items. The agent writes a program that runs many agents in phases, and the resulting workflow run finishes the pieces without batching.

```python
multiagent={"type": "multiagent_20261001", "workflows": {"type": "enabled"}}
```

Every agent in the run uses tokens, so `sessions.create()` should include `budget={"type": "limit", "max_list_cost": {"amount": "2500", "currency": "USD"}}`, which is $25 in cents. Runs aren't available on Amazon Bedrock.